**EFS changes during webhook downtime**

An endpoint disabled over a weekend leaves a blind spot for a platform tracking customers' Enterprise Frontier Safeguards (EFS) status on Claude Platform. If Anthropic withdraws a customer's approval during that time, no event reports it. The same gap covers anything that happened before the endpoint was registered, along with any change for which the final delivery retry failed. These changes call for a scheduled check running alongside the webhook subscription. The event with these delivery limits is `user_profile.program_status_updated`, Anthropic's signal that a customer's EFS status might have changed.